Blender MCP, the MCP server behind the Blender plugin in the Claude marketplace, offers a natural language interface with Blender's Python API, according to its marketplace listing. The listing names two results of that interface: access to documentation is improved, and users are able to explore and understand complex setups.